**Q: How do I point the Anthropic CLI at Amazon Bedrock, and which AWS credentials does it pick up?**

Give it a region. Anthropic CLI (`ant`) 2.15.0, released on 2026-12-01, added the `--bedrock-region` flag and its environment variable, `ANTHROPIC_BEDROCK_REGION`. Either one sends requests to Amazon Bedrock in that region.

```sh
export ANTHROPIC_BEDROCK_REGION=<region>
ant auth status
```

Requests are signed with the credentials that the AWS default credential chain finds. The exception is `AWS_BEARER_TOKEN_BEDROCK`: if that variable is set, its value is sent as a bearer token and requests aren't signed. Other credentials, such as `ANTHROPIC_API_KEY`, take precedence over the region, so run `ant auth status` to see which one is in use.